Rolling out Claude Cowork, Anthropic's desktop product for delegating work to Claude, across a business function raises a sequence of practical questions. A team has to decide where to begin, then how to set up a pilot, and then how to scale the parts that succeed. Anthropic walks through those three topics, including best practices for scaling, in its guide titled "Deploying Claude across your organization."